**A project that lives only on one laptop**

Ravi, a graduate student, keeps his simulation code in a local git repository that he has never pushed anywhere. He assumes he must create a hosted repository before he can run a Claude Code task in the cloud.

He can skip that step. When `claude --cloud` runs with feature-flag fetching on, Claude Code can bundle the local repository and upload it for the cloud session. A repository with no git remote is one case where it does so. Another is a github.com repository without the Claude GitHub App, even if the user connected GitHub with `/web-setup`. Ravi runs the command from his project directory with a task description.

One exception applies: with the HIPAA configuration applied, Claude Code refuses to upload a local repository.